A developer at a small tutoring company is adding video lessons to an iPhone app built with React Native. Before writing any meeting code, she wants to know what the dependency file of a working iOS project is expected to contain, so she has something to compare her own against.

The partner-built Zoom plugin in the anthropics/knowledge-work-plugins repository has iOS setup notes for the Zoom Meeting SDK React Native wrapper, and they address this. The notes report what was observed in the package's sample project: its Podfile, the file that lists an iOS project's dependencies (called pods), includes React Native integration and the required permissions pods.

That gives her two things to look for in her own Podfile: the React Native integration and the permissions pods. The notes describe this as an observation of the sample project and do not list the pods by name.